# Decision guide: getting Claude Tag to reply in a Slack channel with guests

Claude Tag answers "Claude doesn't respond in channels that include guests" when two things are true: at least one Slack guest account is in the channel, and **How should Claude work in channels with guests** is set to **Restrict** for the channel's scope. A scope is the level a setting is applied at: a channel, its workspace, or the **Slack** page. **Restrict** is the default.

| Option | Result | Note |
| :- | :- | :- |
| Remove the guests, or move the conversation to a guest-free channel | Claude replies | No setting changes, so other channels are untouched |
| Set **Channel only** | Claude replies with channel-only access | Covers every guest channel in the scope |
| Set **Full access** | Claude replies with the scope's full access | Only an organization Owner can choose it; covers every guest channel in the scope |

**Can the conversation go on without the guests?** Then remove them or relocate. Guests are listed under Channel details -> Members when filtered by "guests".

**Does Claude need to search the workspace?** It can't do so from a channel that includes guests, and **Full access** doesn't lift that limit. Removing the guests brings search back.

**Must the guests stay?** Change the setting. Go to `claude.ai/admin-settings/claude-tag`, open the **Channels** tab under **Claude's access**, pick the channel, its workspace, or **Slack**, and open the **Advanced** tab.

**Should only this channel change?** Set the value on that channel's own page. A value chosen on a wider scope reaches all the guest channels that the scope covers.

To confirm any of these fixes, mention Claude in the channel and look for a reply.